# Field Notes: Watching File Edits with Hookify

File rules in Anthropic's hookify plugin watch Edit, Write and MultiEdit operations. The plugin's writing-hookify-rules skill offers a starter set of regex patterns for them:

| Concern | Patterns |
|---|---|
| Debug code | `console\.log\(`, `debugger`, `print\(` |
| Security risks | `eval\(`, `innerHTML\s*=`, `dangerouslySetInnerHTML` |
| Sensitive files | `\.env$`, `credentials`, `\.pem$` |
| Generated files | `node_modules/`, `dist/`, `build/` |

To narrow a rule, the skill pairs a check on the file's path with a check on the text being written. This example catches console.log in TypeScript files:

```markdown
---
event: file
conditions:
  - field: file_path
    operator: regex_match
    pattern: \.tsx?$
  - field: new_text
    operator: regex_match
    pattern: console\.log\(
---

Console.log in TypeScript file!
```

A second example, the rule `warn-env-file-edits`, has the same two-part shape with a different operator in its second condition. It fires when `file_path` regex-matches `\.env$` and `new_text` contains `API_KEY`, and its message is a reminder that the file should be in .gitignore.

An operator is the setting that tells a condition how to compare its field with its pattern. These two rules use `regex_match`, for regex matching, and `contains`, for a substring check. Four more are available. `equals` demands an exact match, `not_contains` passes only when the substring is absent, `starts_with` tests the prefix, and `ends_with` tests the suffix.